**Idle connections, big outputs and what a Python developer can do**

A connection that sits idle for a while might be dropped by the network it crosses. For a long Claude API call, the result can be a failure or a timeout with nothing returned. The Anthropic Python SDK softens the effect through a TCP socket keep-alive option, which lessens the impact on some networks and which a custom `http_client` can override. On the application side, the guidance is to avoid pairing a large `max_tokens` with a non-streaming call and to consider the streaming Messages API for longer-running work.